The `morning-plant-pulse` skill, the overnight reporting chain in the Claude for Manufacturing plugin, gives "safe to run unattended" a definition with three properties. The run asks nobody anything. It is idempotent, meaning that a re-run for the same production day overwrites its earlier result and does not add a second one. It reports gaps rather than failing on them. The skill treats each property as a real constraint.